An email-sorting service labels incoming messages and wants Claude to answer without a thinking step. It routes traffic across several Claude models, and its team currently finds out by trial requests which ones allow thinking to be switched off.

Trial requests are unnecessary, because the Claude Platform Models API reports this directly. Since October 5, 2026, `GET /v1/models` and `GET /v1/models/{model_id}` return `capabilities.thinking.types.disabled`. It says whether a given model accepts this setting, which turns thinking off:

```json
{"thinking": {"type": "disabled"}}
```

Support does vary: Claude Opus 5.5, for instance, returns a 400 error for that setting. The service should look up `capabilities.thinking.types.disabled` for each model it uses and include the `"disabled"` setting only in requests to models that are reported to accept it.